While tidying up environment settings she inherited from a colleague, Amara, a site reliability engineer at a publisher, finds two token-signer addresses configured for the team's Claude Tag gateway sample. One ends in `/claude-tag`, and she wonders whether it is still needed.

It is not. Claude Tag tokens used to come from the issuer `https://identity.anthropic.com/claude-tag`, but that issuer is retired. Its discovery document and signing keys are no longer published. Tokens from the current issuer, `https://identity.anthropic.com/agents`, are not affected by the retirement.

The README of anthropics/claude-tag-wif-gateway-sample gives the instruction for anyone who added the retired issuer to `CLAUDE_TAG_ISSUERS` (the comma-separated list) or `CLAUDE_TAG_ISSUER` (the single value): remove it and restart the gateway. Amara deletes the old address from the variable, keeps the current one, and restarts.